A warehouse scheduling tool logs Claude's streamed replies so shift leads can review them. The log currently runs the reasoning and the proposed schedule together, and the developer wants a heading at the moment each part begins.

The Claude API signals that moment with the `content_block_start` event. A block is one part of the response, and the event exposes the new block's type as `event.content_block.type`, with values such as `thinking` or `text`. In the Python SDK, with `stream` opened by `client.messages.stream` and `thinking={"type": "adaptive", "display": "summarized"}` in the request, a label takes little code:

```python
for event in stream:
    if event.type == "content_block_start":
        print(f"\n[{event.content_block.type}]")
```

When Claude thinks, the thinking block with its summary comes before the text block with the answer, so `[thinking]` appears ahead of `[text]`. Claude can also skip thinking, in which case the first label is `[text]`.